**Q: What's the data handling status of a `/v1/messages` call once the `advisor` tool is in it? I want both columns, retention and HIPAA.**

The two columns come out differently. For zero data retention, a `/v1/messages` request with the `advisor` tool is eligible, with restrictions for Covered Models. For HIPAA, that same request is not eligible.

The advisor tool is a beta feature in which a faster executor model consults a higher-intelligence advisor model partway through generation. Covered Models, Claude Opus 5.6 among them, require 30-day data retention unless your organization qualifies to use them with zero data retention. That rule also applies when the Covered Model is only the advisor, and the request fails if your organization or workspace doesn't meet it.